**Q: Found "timed out (no response after 270s)" in `stderr`. Was that my code?**

My report query ran around five minutes. I figured the paused script would simply wait.

**A:** It waits about 4 minutes. In programmatic tool calling on the Claude API, Claude's code in the code execution container (`code_execution_20260120` or later) pauses for your `tool_result`. If none arrives in time, the pending call raises a `TimeoutError` within that code:

```json
{
  "type": "code_execution_tool_result",
  "tool_use_id": "srvtoolu_abc123",
  "content": {
    "type": "code_execution_result",
    "stdout": "",
    "stderr": "TimeoutError: Calling tool ['query_database'] timed out (no response after 270s).",
    "return_code": 0,
    "content": []
  }
}
```

Claude reads the error from `stderr`, and supported models such as `claude-opus-5-6` typically retry the call, so you may see the same request again. In this example `return_code` is still 0.